A mobile developer notices a new file with a date and time in its name in his project folder after asking Claude Code about his usage. He is curious how it was made and why Claude didn't write the HTML from scratch.

The session-report skill, from Anthropic's anthropics/claude-plugins-official repository, starts the report by copying a template bundled alongside its SKILL.md into the current working directory under a timestamped name:

```sh
cp <skill-dir>/template.html ./session-report-$(date +%Y%m%d-%H%M).html
```

In that command, `<skill-dir>` is the directory holding SKILL.md. The skill then tells Claude to change the copied file with Edit rather than Write. The reason is to preserve the template's JS and CSS, which drive the page. Claude changes specific parts of the copy, namely the data block and the commentary blocks, and leaves the scripts and styles in place.